`geometry_path` is a required enum on each line of the claude-for-manufacturing intake form, with the values `C2`, `C1`, `B`, `A` and `none`. It describes how the shape of the part reaches the estimate and is classified from what the RFQ (request for quote) package actually holds. The value decides what the `rfq-to-quote` skill can do at its design step. Classifying is only reading the package and never builds anything, and a line is never relabelled to a path it is not.